**Rootly in the Claude Marketplace**

Rootly is an incident management platform, and the Claude marketplace carries a connector for it at claude.com/marketplace/plugins/rootly-connector. The listing summarizes its purpose in one line: "Connect AI agents to Rootly for incident management, on-call, and reliability data".

The connector takes the form of an MCP server. In this arrangement the server offers a set of named tools, and an application that connects to it, known as an MCP client, gains access to the platform behind those tools. The Rootly MCP server is not limited to one client. Its listing names Claude, Cursor, Windsurf and Gemini, and adds "and others".

Once connected, an agent works through the Rootly API. According to the listing, agents can both query and manage eight kinds of Rootly data:

1. incidents
2. alerts
3. on-call schedules and overrides
4. teams
5. services
6. workflows
7. retrospectives
8. reliability metrics

These categories line up with the three themes of the one-line summary. Incidents are the subject of incident management, schedules and overrides belong to on-call work, and reliability metrics are the reliability data.

Access to Rootly through the server is authenticated, and two methods are supported. One is OAuth2 login. The other is API token auth.